**Which field should my loop branch on?**

*Experienced backend dev, new to Claude. I'm counting requests to decide when a tool exchange is finished, which feels fragile.*

Branch on `stop_reason`, which drives the tool loop in the Claude Messages API. A value of `tool_use` calls for another request, one that carries the tool's result. A value of `end_turn` ends the loop.

In a weather example with `claude-opus-5-6`, the first response contained a `get_weather` call and `"stop_reason": "tool_use"`. The second, sent after the forecast was returned, contained the packing advice and `"stop_reason": "end_turn"`.

Those two are not the only stop reasons the API has, so leave room in your code for a value that matches neither.